**Whether Claude can use websites in a Cowork browser pane**

Opening a website and working with it in a browser pane during a member's Cowork session is something Claude can do only while an organization-level feature is on. Turning the feature off removes that ability from members' sessions. The feature is Cowork's in-app browser, and the Claude API's compliance activities mark its removal with `org_cowork_browser_pane_disabled` and its activation with `org_cowork_browser_pane_enabled`.

```
GET /v1/compliance/activities?activity_types[]=org_cowork_browser_pane_disabled
```